A single-shot `query()` call in the Claude Agent SDK throws in TypeScript, or raises in Python, after it yields an error result. The message loop therefore belongs inside try/catch or try/except. By the time the handler runs, the loop has already received the error result and its cost data. Connection or process failures are different: they yield no result message, so no cost value arrives from them.

```typescript
try {
  for await (const message of query({ prompt: "Summarize this project" })) {
    if (message.type === "result") {
      console.log(`Running total: $${message.total_cost_usd}`);
    }
  }
} catch (error) {
  console.error(`Session ended with an error: ${error}`);
}
```